**Troubleshooting: the text editor tool is declared, but no file ever changes (Go)**

*What you see.* A Go program sends a single Claude API request with the tools below. The response stops on a call to the text editor, and nothing on disk is edited.

```go
Tools: []anthropic.ToolUnionParam{
    {OfWebSearchTool20260318: &anthropic.WebSearchTool20260318Param{}},
    {OfTextEditor20250728: &anthropic.ToolTextEditor20250728Param{}},
},
```

*Why it happens.* Anthropic-defined tools do not all run in the same place. Web search and code execution are server-executed. Bash and text editor are client-executed, so the response holds a `tool_use` block that your application has to handle locally.

*What to check, in order, with the Anthropic Go SDK:*

1. Confirm that the program loops. After each response, compare `resp.StopReason` with `anthropic.StopReasonToolUse`. Run tools only on that value, because any other stop can cut a tool call off. Since web search is server-side, treat `anthropic.StopReasonPauseTurn` separately by re-sending the request.
2. Confirm that the assistant turn reaches the history before the tool calls are processed. `messages = append(messages, resp.ToParam())` does this, turning the `Message` into a `MessageParam`.
3. Confirm that each call is answered. After performing the edit, build the `tool_result` with `anthropic.NewToolResultBlock(block.ID, result, false)`. The arguments are the tool use ID, the content and the `isError` flag.
4. Confirm that the results travel as a user turn: `anthropic.NewUserMessage(toolResults...)` puts all of them in one message. If `toolResults` is empty, leave the loop instead of sending an empty user message.

The same checks apply to a program that declares `ToolBash20250124Param`.